List API Keys and Retrieve API Key are Admin API operations on Claude Platform that report an `expires_at` value for each Developer API key. With that value, you can rotate keys before they expire. The same information is visible without any API call: the API keys table in the Claude Console shows every key's expiration.